Before approving any new tool for her platform team, Hana, an engineering manager, asks for a concrete list of what it does. One of her engineers wants an add-on for Claude Code to help with an aging Go codebase, and Hana's particular question is whether it goes beyond looking up definitions.

It does, going by the marketplace listing for the Go LSP (gopls) plugin, which integrates gopls, the official Go language server, into Claude Code. The listing names six key features: jump-to-definition, find references, comprehensive autocompletion, static code analysis, vulnerability checking and modernization suggestions. The first two concern moving through code and the third concerns writing it. The remaining three bear on Hana's question about older code, since they cover analyzing it statically, checking it for vulnerabilities and suggesting how to modernize it.